An LLM judge is a second model used in an eval, which is a test that models take. Its job is to check an answer and decide whether that answer is right. The judge is one kind of grader, the general term in Claude Academy's Introduction to Evals course for anything that grades an answer. Code can be a grader, and so can a model or a person.